**Q: Users hate it when a long task in our product dies because their Claude billing link was gone all along. Can we catch that earlier?**

Yes, in two ways. In Linked billing (part of Claude Platform OAuth, a beta that can change and might not suit production use), your product can check a customer's link status at the moment they start something that bills them. It can also check every customer on a schedule, which keeps your own view of who's linked up to date. Either approach can reveal an unlink before a request is refused, which matters because Anthropic doesn't tell you when a customer unlinks. The trade-off is volume: more frequent checks surface an unlink sooner and cost you more requests.